A car-rental company's Go service keeps chats short by replacing a customer's oldest messages with a one-line recap before each call. After the move to Claude Opus 5.6, longer chats start coming back as 400 errors.

The recap is the cause. Claude Opus 5.6 ties every `thinking` block, the content block that carries its reasoning, to what preceded it. When such a block is sent back, the Claude API runs a prefix check on three things: the `system` prompt, the `tools`, and the messages before the block. In the Go and C# SDKs the first two fields are `System` and `Tools`, and Ruby spells the prompt field `system_`. If any of the three has changed, the request fails by default.

The rental service therefore has to treat each conversation as append-only, adding new turns at the end and leaving earlier content exactly as it was sent.